Four CWE ids, CWE-798, CWE-259, CWE-321 and CWE-671, change what a review from the Claude Security plugin's GitHub Action displays. A single finding carrying one of them in `cwe_id` or `other_cwe_ids` means that no finding's text and no fix appear in the review, no patches are suggested, and the finding-explanation step does not run. Even with none of them present, patches also require the probe file's `suggest_patches` to be `true`. The plugin's ci-review skill for Claude Code sets these conditions.